**Who to add before restricting the Microsoft 365 connector app**

Everyone who uses Anthropic's remote Microsoft 365 connector needs an assignment before an administrator restricts the connector app, since unassigned users get no token for it. That list covers Claude Desktop users and claude.ai users, and it includes read-only users as well as those who take write actions. The administrator adds these users or groups in the Microsoft Entra admin center, under **Enterprise applications** > **M365 MCP Server for Claude** > **Users and groups**. With the list complete, the last move is on the app's **Properties** page, where **Assignment required?** is changed to **Yes**.